To protect daytime capacity, a food delivery app postpones a big job until 3 a.m. The job measures thousands of menu-translation prompts, and the developer assumes each measurement uses up allowance that live customer chats need.

On the Claude API, that assumption is wrong. Token counting, which estimates a message's input tokens before sending, has rate limits that are separate and independent from those of message creation. Calls to `messages/count_tokens` do not count against the limits for creating messages, and creating messages does not count against the counting limits.

The job can run during the day without consuming the chats' rate limit. It still has to respect its own ceiling, set by usage tier: 5,000 requests per minute on Start, 10,000 on Build, and 20,000 on Scale. The counting calls themselves are free.